**Beginner here. Is there any downside to putting token, call and time limits on everything I build with Claude, just to be safe?**

There is, and it comes in two forms. A stop, such as `max_tokens`, a cap on calls or a task timeout, is enforced from outside the model, and each time one fires it costs an answer. Pressure to finish is the second cost: when Claude paces itself to a signal it can see, such as a task budget, a last-call message or the elapsed time, quality can drop. For those reasons, any limit on a Claude API task gets checked on your eval, the test set that scores the answers. Pick the unit that matches your problem, and set the limit above what healthy tasks need.